Porting session override code for Claude Managed Agents (beta) from Python to another SDK involves renaming some fields. Go developers write `MCPServers`, `System` and `InferenceGeo`. C# matches Go on the last two but capitalizes the server list as `McpServers`. In Java and PHP the names are `mcpServers` and `inferenceGeo`. Ruby adds a trailing underscore to the system prompt field, giving `system_`. These correspond to `mcp_servers`, `system` and the `model` object's `inference_geo` in `agent_with_overrides`.